`POST /v1/organizations/tunnels/{tunnel_id}/certificates`, the deprecated Claude Admin API endpoint that registers a CA certificate for an MCP tunnel, keeps serving existing integrations during the migration window. Those integrations continue with the `mcp-tunnels-2026-05-19` value in the `anthropic-beta` header and the `org:manage_tunnels` scope. After the window, the endpoint will be removed; `/v1/tunnels` on the Claude API is its successor.